A grant-writing assistant has a lead agent that waits for a helper to gather citations. The user stops the helper midway, expecting the lead agent to carry on drafting. Instead the session goes quiet.

This follows from how interrupts work in Claude Managed Agents (beta). A child thread, such as the helper's, normally sends the primary thread's agent a report when its turn ends. A child stopped by `user.interrupt` doesn't send that report. While the primary thread's agent waits on that child, it doesn't start another turn until something else reaches it.

Two examples of what can reach it are a `user.message` event and another thread's report. If the citation helper was the only one working, no other report is on the way, so the app should follow the interrupt with a `user.message`, for instance telling the lead agent to draft without the citations.